**My Claude plugin runs fine with no README. Can I skip it, or toss in a one-liner, when I submit to Anthropic's directory?**

Neither will do. A plugin loads without a README, but publishing requires one. Anthropic's directory displays the README as your listing's description, and validation blocks a submission that has none.

Write at least 40 words. Words inside code blocks don't count toward that number, so a page of sample code with a single sentence falls short. Cover three points:

1. What the plugin does.
2. How to use it.
3. What data it sends.

For the third point, an expense plugin might say: "The plugin sends receipt details and report fields to your Example Corp account through mcp.example.com. It stores nothing itself."